At a radio station, the playlist assistant's Terraform state sits in a storage folder that the whole engineering group can open. Its developer always took the file for a list of IDs, until a colleague quoted the assistant's instructions back to him word for word.

State holds far more than IDs. For Managed Agents resources that the Anthropic Terraform provider (beta) manages, Terraform writes these in plain text:

* agent system prompts
* custom tool schemas
* memory content
* skill files written as `content`, that is, text typed into the configuration

Whoever can read the state can read all four, and marking a value as sensitive only hides it from plan output. There are exceptions. A skill file given as `source`, a path on disk, leaves only its hash. Vault credential secrets and a deployment's GitHub repository token are write-only arguments, which state never stores.